`allowManagedMcpServersOnly` is a Claude Code setting that makes the administrator's managed allowlist of MCP (Model Context Protocol) servers the only allowlist in force. Set it to `true` in the managed settings file, beside `allowedMcpServers`:

```json
{
  "allowManagedMcpServersOnly": true,
  "allowedMcpServers": [
    { "serverUrl": "https://api.githubcopilot.com/*" },
    { "serverUrl": "https://*.internal.example.com/*" }
  ]
}
```

Claude Code honors the key only in managed settings sources, so placing it in another settings scope does nothing. It locks the allowlist, not the denylist: a user may still add `deniedMcpServers` entries to their user settings to block servers.